**Q: Checking something on Claude for Manufacturing: an export spec from the custom-connector skill has to name an owner even if nobody has been assigned yet, yes?**

Yes, as a role. A Tier 7 specification, the scheduled-export rung of the skill's access ladder, names an owner such as "your ERP administrator" or "the IT person who schedules the report" even when no name is known. Asking the user to designate someone does not count. The spec ends with two other items as well. One is how the export fails: silently, as the folder stops getting newer. The other is how that is detected: the freshness check in the `data-consolidate` skill, which is mandatory for that reason.